Full card numbers and full bank account numbers stay out of reach of the product making the payment, the Claude changelog says of a beta feature it announced on October 21, 2026. The feature uses Link, Stripe's digital wallet, for purchases a user approves. The product that pays without access to those full numbers is Claude Duet.